Test runs have left a pile of throwaway Claude configurations behind at a board-game publisher. The developer's teardown script is meant to erase them, cap what Claude in Slack may spend, and flip a rarely used option back.

She created those configurations as Claude Tag Bundles through the Claude Tag API, the Claude Enterprise-only beta for managing Claude Tag in Slack. Her teardown runs into tasks that stay in claude.ai:

- deleting a Claude Tag Bundle,
- managing Claude Tag spend limits,
- changing a Claude Tag setting that isn't one of the API's six settings.

A key with `write:claude_tag` reaches every `DELETE` endpoint that exists, but Bundle deletion is done in claude.ai regardless. The script can print the leftover Bundle IDs, which start with `capp_`, so that someone removes those Bundles there.